The EasyPost plugin, listed in the Claude marketplace, lets a user manage shipping from Claude through a connected EasyPost account, and its tool list includes entries for addresses and for tracking. The address tools are `create_and_verify_address` and `get_address`. The tracking tools are `create_tracker` and `get_tracker`. Each pair has one tool whose name starts with create and one whose name starts with get.